**The Google Cloud region field and `constraints/gcp.resourceLocations`**

**Google Cloud region** is the field in the Claude Console's **Connect storage** dialog that sets where a bucket for Enterprise Frontier Safeguards (EFS, in beta) lives. It stays at `us-east5` unless you select another region, and your organization's `constraints/gcp.resourceLocations` policy must allow whichever one you use. After you click **Continue**, the region can change only if you delete the storage destination and connect it again. The project number and the new bucket name, which should be one unlikely to be in use, are fixed the same way.